On a Mac, running `brew install anthropics/tap/ant` installs the `ant` CLI. Add bun and `jq`, plus an Anthropic API key on which the Managed Agents beta has been enabled, and the full list of requirements is met for Deal Desk, the Claude Managed Agents workshop in Anthropic's `cwc-workshops` repository on GitHub.